**I'm new to this code and was reading through the openshell-policy reference in anthropics/claude-quickstarts. There's a folder called `src/cmapolicy/_proto/`, and my guess is that it's generated by a script and nobody wrote it by hand. Have I got that right?**

Yes, that folder is generated. It contains the Python gRPC client, and the script that produces it is `scripts/gen-proto.sh`. The script's input is the set of four protocol definition files in `third_party/openshell/`, which were copied unchanged from NVIDIA OpenShell at tag `v0.1.2`.

So there are three locations to keep straight inside `managed-agents/self-hosted-sandboxes/openshell-policy/`: the NVIDIA OpenShell definitions live in `third_party/openshell/`, the generator is `scripts/gen-proto.sh`, and the resulting Python client lands in `src/cmapolicy/_proto/`.